Claude Opus 4.8 and Claude Opus 4.7 were both trained on data up until January 2026. This shared date is their knowledge cutoff, the point up to which a model's training data extends. Both models may be unaware of events or information from after January 2026, and either may lack accurate information when a user asks about more recent events.